An ambulance service has a Claude tool that condenses crew reports containing protected health information (PHI). Its developer is adding safeguards for a fleet-maintenance assistant and figures the report tool could either join that workspace or sit next door in another one.

Neither placement is allowed with Enterprise Frontier Safeguards (EFS), which is in beta on Claude Platform. EFS is not a HIPAA-eligible service, and the service's Business Associate Agreement (BAA) does not extend to it, so PHI must never be sent to a workspace that uses EFS. A neighboring workspace fails as well, because the boundary is the organization. The developer runs the report tool in an organization that doesn't get EFS, and the fleet assistant in a different organization that processes no PHI.